**The Retrieve a Message Batch Endpoint in the Claude API**

Within the Message Batches API of the Claude API, one endpoint reports on a single batch: Retrieve a Message Batch. It is an HTTP GET on the path `/v1/messages/batches/{message_batch_id}`, and what comes back is a `MessageBatch` object.

The part of the path in braces is the endpoint's only path parameter. `message_batch_id` is a string holding the ID of the Message Batch, for example `msgbatch_013Zva2CMHLNnXjNJJKqJ2EF`. Retrieving that batch therefore means requesting `/v1/messages/batches/msgbatch_013Zva2CMHLNnXjNJJKqJ2EF`.

The endpoint is idempotent. A program that is waiting for a batch can call it repeatedly, and polling for Message Batch completion is a supported use of it.

Anthropic's example of a successful (HTTP 200) response has ten top-level fields, which fall into four groups:

- Identity: `id`, and `type`, whose value is `"message_batch"`.
- Timestamps: `created_at`, `ended_at`, `expires_at`, `archived_at` and `cancel_initiated_at`, written like `"2024-08-20T18:37:24.100435Z"`.
- Progress: `processing_status`, shown as `"in_progress"`, and `request_counts`.
- Output location: `results_url`.

Of these, `request_counts` is a nested object rather than a single value. It carries five numbers under the keys `canceled`, `errored`, `expired`, `processing` and `succeeded`. Note the spelling `canceled`, with one "l". A polling program can read `processing_status` and these five counts each time it retrieves the batch.